A Claude Code channel, an MCP server that pushes events into your running session, can serve as a chat bridge. You ask Claude something from your phone through Telegram, Discord, or iMessage, and the answer comes back in the same chat. The work itself runs on your machine against your real files. The session must be open for messages to arrive. Channels are in research preview, need claude.ai or Console API key authentication, must be explicitly enabled in Team and Enterprise organizations, and aren't available on Amazon Bedrock, Google Cloud's Agent Platform, or Microsoft Foundry.